Careful self-verification and over-deliberation on Claude Fable 5 can share one cause. The model's most rigorous output, along with sophisticated reasoning and strong checking of its work, often appears under the same condition that can make it gather unneeded context and think past the needs of a routine task. That condition is a higher effort setting, effort being the primary control over intelligence, latency and cost.